At a market-analysis firm, Aisha has a lead agent that hands research to specialist agents. For the hardest judgment calls she wrote her own escalation code that bundles up the conversation, sends it to a bigger model and pastes the reply back. She assumed a session could delegate or escalate, but not both.

Claude Managed Agents (beta header `managed-agents-2026-04-01`) supports both in one session. An advisor, a stronger model that the primary thread consults mid-turn, is declared in the same `multiagent.agents` array as ordinary specialists. In the Python SDK (`anthropic>=0.121.0`), she passes this to `client.beta.agents.create`:

```python
multiagent={
    "type": "coordinator",
    "agents": [
        "agent_01Res...",
        {"type": "advisor", "model": "claude-opus-5-5"},
    ],
}
```

Her coordinator then delegates to the specialist and consults the advisor. A roster allows at most one advisor entry, only the primary thread consults, and an ineligible model pairing returns a 400 on `agents.create`.